**Three ways a user turn can finish**

Anthropic's orchestration mode example for Claude Platform (Python SDK, `claude-opus-5-6`) ends a user turn under three conditions. The response may contain no tool calls, or it may have stopped for a reason outside `tool_use` and `max_tokens`; in both cases its text blocks are joined and returned. The third exit is running out of iterations. A paused response is the exception checked first: it is saved to the history as an assistant message, like every response, and the loop goes around again. The pause value is `stop_reason == "pause_turn"`, and the iteration cap is `MAX_MAIN_TURNS`.

```python
calls = any(block.type == "tool_use" for block in response.content)
if response.stop_reason not in ("tool_use", "max_tokens") or not calls:
    return "".join(block.text for block in response.content if block.type == "text")
```